**Q: What does a finished payment proposal from the ap-processor skill look like?**

The Payment Run reference for that skill, in Anthropic's Small Business plugin, includes a made-up example, Ray's Thursday run:

- 11 bills, USD 22,140 total
- 2 past due: Johnstone USD 1,880 (18 days), Ferguson USD 940 (7 days)
- 1 discount: Watsco USD 6,200 at 2/10, worth USD 124 if paid by Friday
- 3 held: two with quantity variances, one with an unreadable total
- Balance after the run: USD 31,400, with payroll of USD 18,900 clearing on the 15th

One question then states the amount out, the balance left and the upcoming payroll: "That's USD 22,140 out on Thursday, leaving USD 31,400 against an USD 18,900 payroll on the 15th. Send it?"